Promptfoo is the evaluation tool used by the Text-to-SQL with Claude cookbook in Anthropic's claude-cookbooks repository. According to that cookbook's evaluation README, it offers various built-in test types, for which the README points to the Promptfoo docs, and it also lets users define their own. The same README notes that Promptfoo supports various output formats for evaluation results.